A production scheduler asks for a count of open jobs in a session where nothing can execute code. She needs to know how far to trust the number she gets.

The Claude for Manufacturing plugin, in Anthropic's `claude-plugins-official` repository, covers this in its shared file `computed-figures.md`. Without code execution the count was made by reading, and skills are told to say so with the words "counted by reading, not computed — verify before relying on it." The label goes on the figures block, the table listing each reported number, and beside any figure that matters. A hand count is never presented as a computed one. The file calls this `absent-is-not-zero.md` applied to the method rather than the data, and reasons that an unverified number named as unverified is useful, while one dressed as computed is worse than none.